**Rows of a cost report grouped by `tags.claude_apps[<key>]`**

A Usage and Cost Analytics API cost report grouped by `tags.claude_apps[<key>]`, where `<key>` is your tag key, has one row for every tag value with usage or cost. One more row holds usage that has no value. Amounts are in cents. The tag value appears in the row's `group`:

```json
{ "tags": { "claude_apps": { "cost_code": "CC-4410" } } }
```

This grouping includes chat and session tags, and such reports are in beta for eligible Claude Enterprise organizations.